**The system prompt gains memory details automatically**

The system prompt of a Claude Managed Agents session is extended for every mounted memory store, the beta feature holding text documents that persist across sessions. The added text is short and covers five items: the display name, the mount path, the access mode, the store's `description`, and any `instructions` given at attach time. Because the agent receives the location this way, developers have no need to spell out the directory in their own prompts.